**Routing requests when a product has two offerings**

Which offering a request belongs to decides which user profile it may carry, even when two offerings ship inside a single product. If you provide Enterprise Frontier Safeguards (EFS) on Claude to your own customers through a product with both kinds of offering, keep the promptable offering's requests on per-customer user profiles. Bundling it with a non-promptable offering creates no exception, and its traffic stays off the shared user profile.